A quality control technician has downloaded a ZIP file that should let Claude convert his plate reader exports into a standard format. He opens Claude.ai to upload it and finds nowhere to put it: he sees no skills area and no Add option.

The setting to check is code execution. An individual Claude.ai user who doesn't see skills or Add should search Settings for "Code execution" and make sure it is on. If the technician's account is on a Team or Enterprise plan, he should contact his team admin. Once skills and Add appear, he opens skills in Claude, selects Add, chooses the upload option and selects the ZIP for `instrument-data-to-allotrope`. That skill, Instrument Data to Allotrope, converts raw instrument files into Allotrope Simple Model (ASM) JSON or flattened 2D CSVs.